Hungry users of a food-truck finder type things like "Who's serving tacos?" with no neighborhood. The lookup function requires one. In testing, the assistant sometimes asked where the user was and sometimes searched an area nobody had named.

The app uses Claude Sonnet, the family that includes Claude Sonnet 5.6, for tool use on the Claude API, and both outcomes fit how it handles a missing required parameter. Claude Sonnet might infer a reasonable value and put it in the `input` of its `tool_use` block, the structured call that the application runs. It might also ask the user.

Asking is especially likely when Claude Sonnet is prompted to think before outputting a tool request, so the developer can add that instruction. It still might infer a value. Claude Opus is much more likely to notice the gap and ask, though that isn't guaranteed either.